**Bringing earlier sessions over on a device used with a test organization**

Suppose a Claude Desktop device migrated its user's work into a test organization in the Enterprise Admin Console and later signs in to a different admin console organization. The earlier work is not migrated a second time, because a device that has already migrated into one admin console organization doesn't migrate into another. The alternative available to the administrator is to let the user import earlier sessions.